Idle subagent threads still take up room in a session on a self-hosted Claude Managed Agents server. With default settings, a session that holds 5 busy threads and 20 idle ones has reached its limit of `25`, so its agent is blocked from starting a new subagent. A thread stops counting only once it's archived or terminated. The limit itself is `limits.max_live_subagent_threads` (`CMA_LIMITS__MAX_LIVE_SUBAGENT_THREADS`), which an operator can set as low as `1` or as high as `4000`.